**Q: We've got a bug fix, a new feature and a breaking change queued up for our Claude Code plugin. How do I decide which number to bump for each kind of change?**

The `version` field in `plugin.json` follows semantic versioning, written MAJOR.MINOR.PATCH, and the manifest reference in Anthropic's plugin-dev plugin assigns each part a meaning. MAJOR is for incompatible API changes and breaking changes. MINOR is for new functionality that stays backward-compatible. PATCH is for backward-compatible bug fixes. Your bug fix is therefore a PATCH change, the feature is MINOR if it stays backward-compatible, and the breaking change is MAJOR.

The reference's examples are `"0.1.0"` for initial development, `"1.0.0"` for the first stable release, `"1.2.3"` for a patch update to 1.2, and `"2.0.0"` for a major version with breaking changes.